**Starting an MCP server build with a coding agent**

To begin a build, a developer who has installed the `mcp-server-dev` agent skills simply asks the coding agent for help building a Model Context Protocol (MCP) server. No special command is required, although calling the skill explicitly through the agent's own skill-invocation syntax also works. Either approach activates the plugin's entry skill, which is named `build-mcp-server`.